**My MCP server runs over Streamable HTTP and never sees a `notifications/cancelled` message, even when users hit Stop in the client. Is the client broken?**

Probably not. In the Model Context Protocol (MCP) specification, version 2026-07-28, a client on the Streamable HTTP transport cancels a request by closing the SSE response stream for that request. No `notifications/cancelled` message is required or expected on this transport, so a handler waiting for one is watching the wrong signal.

Watch the connection instead. The server MUST treat a client disconnect as cancellation of that request. The explicit notification is how clients cancel on the stdio transport, which has no per-request stream to close.